A miscapitalized product name, a phrase from the brand's "avoid" list, a preferred term used wrongly and jargon pitched at the wrong level for the target audience are all wording problems. So is incorrect formatting of a feature name or other branded term. When brand guidelines are configured, Anthropic's Marketing plugin looks for these under the Terminology and Language check of its `brand-review` skill, published in the anthropics/knowledge-work-plugins repository.